The verification step of the claude-tag-data-viz graphing skill is a minimal smoke-test render. It imports chartkit from the skill's scripts directory, applies the theme, draws three bars in the accent color, adds the title frame and saves. The path `/path/to/graphing/scripts` stands for the real absolute path.

```bash
python3 -c "
import sys
sys.path.insert(0, '/path/to/graphing/scripts')
import chartkit as ck
import matplotlib.pyplot as plt
c = ck.theme()
fig, ax = plt.subplots(figsize=(8, 4))
ax.bar(['A', 'B', 'C'], [10, 30, 20], color=c.accent, width=0.5)
ck.finish(ax, title='chartkit smoke test')
print(ck.save(fig, '/tmp/ck_smoke'))
"
```

Claude then confirms that a non-empty PNG was written and reads it back to check that it renders correctly.